**Q: How does the Epilepsy Foundation keep adding AI when it handles sensitive health data?**

David-Alexandre Jost, the Foundation's Chief Technology and Innovations Officer, pointed to governance when Anthropic asked him this in a Q&A about its use of Claude. He said the organization built its foundation on AWS, creating an environment that can comply with HIPAA and other requirements. Within it, the Foundation decides what personal or health information gets shared and what does not, how it is stored, and whether developers or researchers can access it. Jost described those controls as already baked into the system. Knowing how to store the information and share it under set policies is, he said, what allows the Foundation to keep expanding what AI touches.